Two colleagues at an aquarium-supply shop need different help. One is sketching a new tank-care advisor and wants the rules for resending history. The other owns a running order agent on Sonnet 5.5 that loses its reasoning somewhere.

Both are dealing with preserved thinking, the check on models such as Sonnet 5.5+ that a replayed `thinking` block's `signature` matches the conversation sent before it. Two `/claude-api` subcommands divide the work.

`migrate` explains the check and lists the append-only form of each edit, which suits the colleague who is still learning the rules.

`preserved-thinking-migration` is the executable form for a harness that already exists. It scans, measures, fixes and re-measures, finding which edits this particular code makes. The order agent's owner runs:

```
/claude-api preserved-thinking-migration
```